Last night Yusuf debugged a payment form with Claude Code in his terminal and then closed it. Today he wants that conversation in the Claude Desktop app, launched straight from his shell.

With a Claude subscription, the `--desktop` flag (Claude Code v2.1.285 or later, same requirements as `/desktop`) can open an existing CLI session. For the most recent conversation in the current directory:

```bash
claude --desktop --continue
```

For another session, he passes the ID that `/status` shows:

```bash
claude --desktop --resume <session-id>
```

Claude Code prints `Opening session <session-id> in Claude Desktop`, the session opens in the app, and the command exits. Only the ID is accepted; a session name or transcript path doesn't work in its place. Claude Code also doesn't move a session that is open in another terminal or still running in the background.